Product revenue for a specific window, needed for a quarterly review, a reorder cycle or a price check, has to come from somewhere that honours dates. Anthropic's Small Business plugin names the invoice list, or Shopify's sales dataset for the online slice, and has the skill state which was used. The QuickBooks call to avoid for this job, per `quickbooks-report-traps.md`, is `qbo_accounting_get_sales_by_product_summary`. Its figures are labelled with the payload's `period`, are never presented as covering a period, and never feed period-over-period product growth.